**Q: I thought the session ID on a Claude for M365 model request was always the conversation ID. So why do several background requests from one laptop have the same ID all day?**

The conversation's ID is used for chat messages. Helper requests, the extra calls Claude for M365 makes to the model endpoint for jobs such as summarizing a long conversation or writing the status line, get their session ID another way. It is built from three things: the kind of helper request, the device identifier, and the date in UTC.

As a result, all helper requests of the same kind from the same device on the same UTC day share one session ID, which explains the repetition you see.